# Code review: logging the result of a Compliance API file deletion

A teammate submitted a Python helper that runs after a call to the Delete file endpoint of the Claude API's Compliance API, `DELETE /v1/compliance/apps/chats/files/{claude_file_id}`. The argument `body` is the parsed JSON response.

```python
def log_deletion(body):
    if body["type"] == "claude_file_deleted":
        print("Deleted", body["id"])
```

For reference, a successful call comes back as HTTP 200 with a body like this one:

```json
{
  "claude_file_id": "claude_file_xyz789",
  "id": "claude_file_xyz789",
  "type": "claude_file_deleted"
}
```

**Comment 1: switch away from `id`.** The helper prints the right value for that body, but `id` is deprecated in this response. Its replacement is `claude_file_id`, the string field that reports which file was deleted. Since `id` always holds the same value as `claude_file_id`, the change does not alter what gets logged.

**Comment 2: do not index `type` directly.** Comparing against `"claude_file_deleted"` is correct, because that constant string is how the response confirms a deletion. The field is optional, though, so `body["type"]` would raise a `KeyError` on a response that leaves it out. Its default is `"claude_file_deleted"`, which makes a natural fallback for `.get`.

**Suggested revision:**

```python
def log_deletion(body):
    if body.get("type", "claude_file_deleted") == "claude_file_deleted":
        print("Deleted", body["claude_file_id"])
```

With the sample body, the revised helper prints `Deleted claude_file_xyz789`.